**With `display: "omitted"`, do Claude's progress updates still carry text? And is it a beta?**

No on both counts. The `thinking.display` field in the Messages API sets the text for two kinds of thinking block, reasoning blocks and progress update blocks, and `"omitted"` leaves both empty. It needs no beta header.

```json
{"thinking": {"type": "adaptive", "display": "omitted"}}
```

When you stream, no thinking text is sent, so the answer starts sooner. The value doesn't switch thinking off, though: what Claude generates, what you're billed, and the signature stay the same.

If you want text in progress update blocks while reasoning blocks stay empty, use `"updates"`, which requires the beta header `thinking-display-updates-2026-08-18`.